By default, `AsyncAnthropic`, the async Claude API client in the Anthropic Python SDK, runs on an httpx2 backend. When a workload has high concurrency, the recommended alternative is aiohttp. The change has two parts: install `anthropic[aiohttp]`, then fill the client's `http_client` argument with an instance of the class that provides the aiohttp backend, `DefaultAioHttpClient`.

```python
from anthropic import AsyncAnthropic, DefaultAioHttpClient

async with AsyncAnthropic(http_client=DefaultAioHttpClient()) as client:
    ...
```